The Brand24 app for Claude comes with example questions in its Claude marketplace listing, and the first is "What's the current sentiment around my brand?" According to the listing, asking Claude this with the app does two things. It shows how people feel about the brand, which is what sentiment refers to here, and it identifies the topics driving positive or negative conversations. The answer is based on the user's Brand24 data.